**Q: I'm reviewing a teammate's diff and it adds `httpx2`. A familiar name with a digit on the end looks like a typosquat to me. Should I reject it?**

You can approve it. A typosquat is a malicious package named to resemble a popular one, and reviewers and supply-chain scanners often flag unfamiliar names on that suspicion, but `httpx2` is legitimate. It is the HTTP dependency of the `anthropic` Python SDK itself as of 1.x, replacing `httpx`.

Its provenance: `httpx2` is the maintained fork of `httpx` by the original author of `httpx`, it is published by Pydantic at `github.com/pydantic/httpx2`, and its version line is 2.x. A project that imports it directly declares `httpx2>=2.0`. Ask your teammate to put one line with those details in the pull request description, so the next reviewer or scanner alert can be settled quickly.